**riv2025-long-horizon-coding-agent-demo: what controls log naming and retention?**

Two CDK context variables handle this in the archived re:Invent 2025 demo. `agentRuntimeId` is used for log group naming, and its default is only the placeholder `YOUR_AGENT_RUNTIME_ID`. The stack's CloudWatch log group follows this pattern:

```
/aws/bedrock-agentcore/runtimes/<YOUR_RUNTIME_ID>-DEFAULT
```

Retention in CloudWatch is set by `logRetentionDays`, which defaults to `7`. Like the stack's other context variables, both are overridden at deploy time with `cdk deploy -c key=value`. The onboarding guide says to always deploy through `make deploy-infra` so that the VPC and role values are right.